Cache-read share is a check for agent loops on the Claude API, where most input tokens should be read from the prompt cache. To apply it, compare `cache_read_input_tokens` in a response's `usage` with the sum of `input_tokens` and `cache_creation_input_tokens`. When the read count is small beside that sum, confirm two things: that prompt caching is engaged, and that the prompt prefix stays the same from one request to the next.